January 31, 2025 is the date given for two filing tasks in an Anthropic sample covering tax year 2024: the 1099-NEC forms for contractors and the 1096 transmittal that goes to the IRS. Listed ahead of them are gathering W-9 forms that are missing, verifying whether possible corporations are exempt, and settling how PayPal's 1099-K overlaps with 1099-NEC reporting for contractors paid through PayPal. Together these seven items form the accountant checklist in the year-end worked example of tax-season-organizer, a skill in the Small Business plugin.